A bike courier cooperative's dispatcher app has a settings file full of older claude.ai project IDs. After those projects were upgraded, its developer wants to translate each old ID into the new one.

An upgrade archives the classic project and creates a project with its own ID in the new projects experience. No field links the two IDs, so the upgraded ID has to be found separately. It appears in the project's claude.ai URL, after `/project/` and before any question mark. In Python:

```python
def upgraded_id(url):
    return url.split("/project/")[1].split("?")[0]
```

Other sources are the spend Export CSV, the Claude Enterprise Analytics API, and List projects in the Compliance API. The last needs `read:compliance_user_data`, which reads every chat, file, and project and belongs on a separate key from the one that sets project tags (beta, header `ce-project-tags-2026-10-09`).